When looking for the Microsoft Purview classification of a file uploaded to a claude.ai project, check the Compliance API's Activity Feed, which might show the label, though that is not guaranteed. Get file metadata and Get chat messages won't help here. For project files, both leave `purview_sensitivity_labels` out or return it as `null` every time, whether or not the file is labeled. Label reporting is a beta feature for Claude Enterprise organizations.